"The face PD-1 engages in entry 4ZQK, so a binder there competes with PD-1" counts as a proper justification for a binding site, whereas "A hydrophobic patch" does not. The first statement points to a deposited structure and states the consequence of binding there. This contrast is how Anthropic's Binder Gauntlet guide, in the `anthropics/life-sciences` repository, illustrates its standard for choosing a site when designing de novo miniprotein binders: cite residues found in the deposited entry, and say what a binder on them would do.